**I've never written a line of code. Isn't Windsurf only useful for professional programmers?**

Not by Windsurf's account. Jeff Wang of Windsurf, quoted in Anthropic's case study on the Claude-powered coding platform, described a trial with colleagues who had no programming background: "I had our recruiters who've never programmed try it. They started building games right away. It just worked." He added, "It gets all the right libraries, creates the files and folders, even writes the documentation. Anybody can be a developer with this." The case study says the platform has value both for coding newcomers and for experienced developers working on production codebases.